Inventory, pricing, campaign, analytics, and catalog systems sit behind one connection point, while cart, order, fulfillment, policy, preferences, and catalog services sit behind another. The first serves an agent for store operators, and the second, which the developer implements, serves an agent for customers. A method for moving money or placing an order does not exist on the customer side. In the open-source Claude for commerce blueprint, these connection points are the backend interfaces of the merchant agent and the shopping agent respectively.